Sofia's LLM gateway has a catch-all rule that passes any unrecognized path along to the model provider behind it. After her newsroom rolls out Claude Desktop, she notices calls to `/api/oauth/usage` in the logs and considers letting the rule handle them.

That request should stay at the gateway. Claude Desktop sends `GET /api/oauth/usage` to learn the limits of the individual user, which it shows under **Settings > Usage**. A model provider's answer isn't about that user, so the gateway shouldn't forward the request.

Sofia adds an explicit route ahead of the catch-all, with two possible replies. It can answer `200` with the reporter's own limits as JSON, where `limits` is required and is an empty list for someone with no limit. It can also answer `404` to show no limits, which she chooses until per-user tracking is ready.